**Q: Didn't Quora use Anthropic's batch API just for internal analytics that users never see?**

No. According to Anthropic's October 8, 2024 announcement of the Message Batches API, Quora used it to create new end-user features. Quora, a user-based question-and-answer platform, applied the Batches API to summarization and highlight extraction. The Batches API is Anthropic's way to submit large groups of queries for asynchronous processing at a 50% discount compared with standard API calls, and Anthropic featured Quora as the customer spotlight in that announcement, alongside comments from Quora Product Manager Andy Edmonds.